Flipping one switch worries the platform engineer at a sports-statistics company. Match recaps, a fantasy-league chatbot and a caption generator each have their own Claude workspace. The engineer wants company-owned storage for the recaps only, and wonders what else the change will touch.

On Claude Platform, Enterprise Frontier Safeguards (EFS) works per workspace. EFS is a beta offering that gives eligible organizations Zero Data Retention (ZDR) with customer-owned storage, and it is turned on one workspace at a time. The chatbot and caption workspaces don't change, and that holds even if one of them is on Legacy ZDR.

Inside the recap workspace, the reach is total across models. EFS applies to every request to every model there, including models that don't require data retention. If the recap service calls several Claude models, all of them are under EFS.